For months, a single feed delivered vulnerability alerts from across the company to the security operations desk where Bilal works. That feed has gone silent, although individual teams say their own project alerts still arrive in Slack.

The feed was an organization-wide webhook in Claude Security, which is in beta for Claude Enterprise plans. When projects moved to the new experience from the earlier version, retired on November 23, 2026, a project's own webhooks were copied where possible, but organization-wide webhooks were not copied.

It has to be created again, and the person who can do that is an organization owner. The owner opens the Webhooks page in Claude Security and creates the webhook, choosing "All shared projects." Bilal should also check the desk's receiver, because scan completed events are no longer sent and finding IDs are now strings.